Protected health information must stay out of some workspaces on Claude Models on Google Cloud (Anthropic managed), even when the company has signed a Business Associate Agreement. The workspaces in question are those using the beta Enterprise Frontier Safeguards, which falls outside that agreement and isn't HIPAA-eligible. Moving the data to a different workspace isn't the prescribed fix; the place for it is another organization, one where HIPAA readiness is on.